**Non-promptable offerings, earlier ZDR terms and the Platform terms**

Non-promptable offerings are one of two circumstances in which the **Platform Zero Data Retention terms** might be unnecessary for a Claude Platform company: the exception applies if those are the only offerings you have. The second circumstance is having accepted zero data retention (ZDR) terms at an earlier point. Neither case is a guaranteed exemption, so ask your Anthropic account team before continuing with acceptance in the Verification Portal.